**I assumed every plugin subcommand had a slash version in Claude Code, but I can't find a plugin update under `/plugin`. How do I see what exists, and how do I refer to a plugin?**

`/plugin` covers only part of the set. Subcommands it lacks, `update` among them, are run from your shell as `claude plugin`. To see what the session command does offer, type `/plugin help`, which prints the subcommands inline on Claude Code v2.1.337 or later.

Wherever a `/plugin` command takes a `<plugin>` argument, you can give either the plugin's bare `name` or the qualified form `name@marketplace`, which adds the marketplace it comes from.